Jonas, a developer at a state revenue department, hears that his team's Windows laptops can't run Claude Desktop's virtual machine yet and that administrators will limit the app for now. He worries about losing his coding sessions and about setup prompts he can't approve.

In Claude for Government, the limit is the **Claude Desktop home** setting, switched to **Chat only** by a tenant administrator or organization owner. With it in effect on a current version of Claude Desktop, his Code sessions are unaffected. He keeps Chat, though without Advanced file analysis, and he goes without Cowork, the agentic workspace.

The app neither downloads nor starts the virtual machine for him. It also doesn't show him the **Additional setup needed** card, which otherwise appears to users with Cowork or Advanced file analysis on devices lacking the Virtual Machine Platform feature.